On Monday morning, a loan officer at a mortgage lender wants to know which of his pending closings need something from him, without opening each file one by one. He already works with his title company through Qualia Connect, the service where lenders, real estate agents and other parties to a closing deal with their title company.

The Qualia Connect plugin in the Claude marketplace fits this need. According to its listing, the plugin connects his assistant to his Qualia Connect account, which lets him see which orders need attention. For any single order, he can then check its status, its tasks and its messages. The plugin's tools include list_orders, get_order_details and show_order_progress. He can start with the orders that need attention and then look more closely at the one closing this week.